**New to this. A teammate sent me a Claude Code artifact, and claude.ai is asking permission to use my connectors. What happens if I say no?**

The page still opens, but without its live sections. An artifact is a web page published from a Claude Code session, and some artifacts fetch current data through MCP connectors, the tools connected to your claude.ai account. Before the page makes its first connector call, claude.ai asks each viewer for permission.

Declining leaves you with the rest of the page and no connector-fed content. The same thing happens if you haven't connected a connector that the page uses. Artifacts can make connector calls on Pro, Max, Ultra, Team, and Enterprise plans with Claude Code v2.1.209 or later.